Requests under `/v1/organizations/webhooks` (Claude API organization webhooks, beta) return a `400` when the `url` doesn't meet the rules for endpoint URLs or when a create request lists no event types. In both cases the error message says what's wrong. A `400` also comes back if the organization has no default workspace. This Python SDK call lists event types as creation requires:

```python
client = anthropic.Anthropic()

endpoint = client.beta.organization.webhooks.create(
    url="https://example.com/anthropic-webhooks",
    name="Key events",
    enabled_events=["external_key.failed", "external_key.recovered"],
)
```